Sunita, a data engineer, is designing a table to hold a copy of her Anthropic organization's token issuers. She needs to know which columns describe each one.

She can model it on the example response of List Federation Issuers, the beta organization endpoint `GET /v1/organizations/federation_issuers` of the Claude API. Each entry there is a federation issuer object whose `type` is `"federation_issuer"` and whose `id` begins with `fdis_`, as in `fdis_01SDCCSbTxrXDpWc1phhtcfK`. The example object also has these fields:

- `name` and `issuer_url`, shown as strings
- `jwks` and `poll_status`, shown as nested objects
- `check_jti`, shown as `true`
- `max_jwt_lifetime_seconds`, shown as `0`
- `jwks_polling_disabled_at`, shown as a timestamp

Her sync job needs an OAuth access token with the `org:admin` scope, as Admin API keys are not accepted.